A science homework helper lets Claude run code to check students' answers. For an internal dashboard, the developer wants to log how often code actually ran, and has been scanning the reply text for hints.

The Claude API reports this directly. Usage of the code execution tool appears in the response's `usage` object, inside `server_tool_use`, as `code_execution_requests`:

```json
{
  "usage": {
    "input_tokens": 105,
    "output_tokens": 239,
    "server_tool_use": {
      "code_execution_requests": 1
    }
  }
}
```

The dashboard can read `usage.server_tool_use.code_execution_requests` from each response and store it next to `input_tokens` and `output_tokens`. In this example, the response records one code execution request, 105 input tokens and 239 output tokens. Summing the field across responses gives the helper's code execution request total without parsing any prose.